According to "Using LLMs to secure source code," Anthropic's May 2026 guide to scanning with Claude Opus, a sandbox does more than protect systems: it also proves exploitability. In static scanning, the model reads code and hypothesizes what might break, but it cannot test whether a path is reachable or whether a compensating control exists. It may therefore flag unexploitable code-correctness bugs. When teams built a sandbox in which the agent could compile code, run tests, and detonate a proof of concept, non-exploitable findings dropped significantly.